**Troubleshooting: the agent's web tools reach too much, or too little (Claude Managed Agents, beta)**

In Managed Agents, a session runs an agent in an environment, and the agent's toolset can include `web_search` and `web_fetch`. The reach of those two tools can depend on the environment as well as on the toolset.

**Symptom: the tools cannot use a site that the toolset permits.** Look at the environment's networking mode. Under `limited` networking, the environment's `allowed_hosts` list also applies to `web_search` and `web_fetch`. Check whether the host is on that list.

**Symptom: after a switch to `unrestricted` networking, the agent fetches from any site.** This is expected, because `unrestricted` networking places no limit on either tool. The restriction now has to come from the agent toolset.

**Symptom: there is nowhere to put a host list in a self-hosted environment.** An environment with `type: "self_hosted"` has a bare `config`:

```json
{"type": "self_hosted"}
```

Neither `networking` nor `packages` applies to it, and a self-hosted environment does not limit the two web tools.

**Fix for the last two symptoms.** Configure each tool in the agent toolset:

- `enabled: false` switches the tool off.
- `allowed_domains` or `blocked_domains` restricts the domains for that tool.

The settings are per tool, so an agent can have `web_search` turned off while `web_fetch` stays on with a domain restriction. They work in both environment types, self-hosted or not, which also makes them worth checking for the first symptom.